**Q: I'm a developer. After mocking up an interface in Claude Design, which partners help turn it into something that ships?**

Four partners describe such a route in their statements on Anthropic's Claude Design product page. Replit says its connection, which it calls the Claude Design MCP integration, lets builders design on-brand apps in Claude Design and then build, refine, and ship them in Replit. Lovable says people can bring their ideas to life inside Lovable as production-ready applications.

Vercel says designers and developers can take a first concept to a polished, on-brand interface and push it straight to Vercel to ship. Wix says Claude Design connects to Wix Headless, which gives designers a straight path to Wix's backend infrastructure without leaving their creative process.